**Staging runs the same MCP service on port 8443 instead of the default. Can my production vault credential cover it too?**

Not through URL matching. Claude Managed Agents (beta) pairs a vault credential with an MCP (Model Context Protocol) server by comparing the credential's `mcp_server_url` with the agent's declared `url`, and a non-default port makes them different servers.

Three differences are forgiven: upper or lower case in the host, an explicit default port, and a trailing slash. Three differences break the match: another path, another subdomain, and a non-default port such as your 8443.

For staging, the vault needs a credential whose `mcp_server_url` refers to the staging address, port included. Without one, the connection is attempted unauthenticated, and a server that requires authentication triggers `mcp_authentication_failed_error`.